**What `maxEffort` and `defaultModelEffort` do for an unmapped model ID**

`maxEffort` and `defaultModelEffort` still work for a model ID that Claude Desktop on third-party (3P) doesn't recognize and that has no `behavesAs` mapping. This holds on providers other than Amazon Bedrock and Google Cloud's Agent Platform, and on every provider in version 20.24353.0 or later. Conversations and sessions never run above the entry's `maxEffort`. If the model is the default, new ones start at `defaultModelEffort`, up to that cap. With only `maxEffort` set, they start at the cap or, in 20.24353.0 or later, at High if the cap is higher.